**Checklist: hunting for exposed credentials in self-hosted Claude Managed Agents**

An upgrade leaves previously exposed secrets valid, and only replacing them ends the exposure. The first three checks can be completed before you upgrade. The replacement in the fourth has to wait.

- [ ] **Server logs.** If anyone gave `cma-server-admin` an environment key in place of an ID, the key might have been logged. Environment keys look like `sk-ant-oat01-...`, so search for that prefix and replace every key that turns up. For logs saved to a file, this search works:

  ```bash
  grep -n 'sk-ant-oat01-' server.log
  ```

- [ ] **Environment variables of your own workers.** A worker that holds the server API key in an environment variable lets agents read it. Remove the key from the worker before anything else. Next, replace it with the procedure used for the sample server API key, and replace your environment keys too.

- [ ] **The `srt` sandboxing script.** Where your own workers use it, sandbox code could read the environment key. Set up the script and its policy again from the documentation in the new archive, and only then replace the key.

- [ ] **Egress gateway credentials.** If you use the egress gateway, list the `environment_variable` credentials whose value contains `%25` or ends in `%2`, since sandbox code could read them. Replace them once every egress gateway is upgraded. A value such as `k9%25x` or `k9x%2` belongs on the list.

The last three checks share a pattern: the path that exposed the secret is closed before the new secret is issued. For the worker and the `srt` script, your own change closes it. For the gateway, the upgrade does, and an earlier replacement would be exposed as well.